**As an admin, how do I stop developers from re-opening read paths in the Claude Code sandbox? And would that also discard the extra blocks they add?**

Set `sandbox.filesystem.allowManagedReadPathsOnly` to `true`. It is a Boolean that only managed settings can contain, and its default is `false`, under which `allowRead` entries from other settings files can merge in.

```json
{
  "sandbox": {
    "filesystem": {
      "allowManagedReadPathsOnly": true
    }
  }
}
```

With it on, Claude Code honors only those `allowRead` entries (paths re-opened for sandboxed reads) that come from managed settings. Your developers' blocks survive: `denyRead` entries are still merged from every settings scope the session loads.